**Q: Hackathon tomorrow. Give me the outline for getting an autonomous Claude agent running, plus any faster route.**

With Claude Managed Agents (beta), the path has four steps:

1. Create an agent, which defines the model, system prompt and available tools.
2. Set up an environment, the configuration for where sessions run.
3. Start a session, a running instance of the agent in that environment.
4. Stream the agent's responses.

If you'd like the setup done for you, Claude Code can set up the agent. Enter this in Claude Code:

```text
/claude-api managed-agents-onboard
```

On the Claude API, you also need a Claude Console account and one authentication option, such as `ant auth login` or an API key.